**Briefing: Claude Marketplace and Anthropic commitments, September 2026**

*What it is.* Companies that build with Claude also depend on other software, such as Snowflake for storing and analyzing data or Vercel for running apps. Claude Marketplace lets a company with an Anthropic commitment put part of that commitment toward partner tools its teams already rely on, with no new budget request.

*Who has used it.* In an article dated September 23, 2026, Anthropic described three customers. CodeRabbit expanded its Vercel plan through Claude Marketplace. Power Digital and ThoughtSpot each expanded their Snowflake capacity using the Anthropic commitment they already had.

*What sellers get.* Anthropic describes the marketplace, for sellers like Snowflake and Vercel, as a way to reach customers who already build on Claude and to offer those holding an Anthropic commitment a faster way to buy.

*Snowflake's view.* Omar Bed-Mohamed, Director, Enterprise Technology Partnerships at Snowflake, said that Claude runs directly in Snowflake, so customers' governance, context and permissions are already in place. In his words: "Claude Marketplace makes it easy to extend that relationship, letting customers direct part of their Anthropic commitment straight to Snowflake for AI workloads."

*Availability.* As of September 23, 2026, using an Anthropic commitment this way was in limited preview. Holding a commitment did not settle eligibility; a customer with one had to talk to its account team or submit a request to find out whether it qualified.